**`betas` option of the Claude refusal fallback middleware**

`betas` lists the betas that the client-side refusal fallback middleware (a beta Claude SDK feature that retries refused requests) adds to every request it handles. The option exists in the Python, TypeScript, C#, Java, and Ruby SDKs, and its default is `fallback-credit-2026-07-01`. Setting it to an empty list sends no betas, and refusals then arrive without a credit token. Go and PHP work differently: those two SDKs always send `fallback-credit-2026-07-01`.